A lecturer preparing a protein-engineering workshop wants students to try designing a small binding protein on a real target. She clones a repository, opens its sample folder and finds no structure files, so she wonders where the data is and who owns it.

The folder is `binder-gauntlet/sample` in Anthropic's life-sciences GitHub repository. Binder Gauntlet is a guide to designing de novo (from scratch) miniprotein binders, and its sample target for a first run is the IgV domain of human PD-L1. The files are absent because nothing is redistributed. Each user fetches them with `fetch-sample.sh` from the Protein Data Bank (CC0 1.0 public-domain dedication) and UniProt (Creative Commons Attribution 4.0), under those databases' own terms. The README states that no sequence or structure comes from a customer, a sponsor or an unpublished source.